A physics graduate student asks Claude in VS Code to explain the formula behind a simulation routine. The reply shows raw markup like `\frac{a}{b}` where she expected a neatly drawn fraction, so she has been pasting it into another tool to read it.

That markup is LaTeX, the code used to describe math. When a response in the Claude Code VS Code extension displays LaTeX code instead of an equation, there are two things to do, in order.

First, she checks that the extension is version 2.1.301 or later; updates are available in VS Code's Extensions view. Second, she asks Claude to send the formula again by itself as a `$$` block, for example: "Send that formula again on its own, as a `$$` block."